**Q: Tool round trip is done and I have a response object from the Claude Python SDK. How do I get a plain string to show my user?**

The response's `content` is a list of blocks, so you pick out one that has text. The Claude Cookbook recipe "Using a calculator tool with Claude" (April 3, 2024) takes the first block with a `text` attribute:

```python
final_response = next(
    (block.text for block in response.content if hasattr(block, "text")),
    None,
)
```

If no block has text, `final_response` is `None`. In the recipe, `response` is either the result of the follow-up `client.messages.create` call, made after the calculator ran, or the first response when Claude didn't request the tool. The same expression covers both cases.